# How to archive a service account with curl

These steps archive a service account (a named non-human identity in your organization) through the Claude API's beta Archive Service Account endpoint.

**1. Get the right credential.** The endpoint takes only an OAuth access token with the `org:admin` scope. An Admin API key will not work here. You can obtain the token in either of two ways: run `ant auth login --scope org:admin`, or get it through a workload identity federation (WIF) rule.

**2. Clear any live federation rules.** If a non-archived rule still targets the account, the call fails with HTTP 400, so archive or retarget those rules first.

**3. Send the request.** It is a POST with an empty body, and the credential goes in the `Authorization` header as a Bearer token:

```bash
curl https://api.anthropic.com/v1/organizations/service_accounts/$SERVICE_ACCOUNT_ID/archive \
    -X POST \
    -H 'Content-Length: 0' \
    -H 'anthropic-version: 2026-10-21' \
    -H "Authorization: Bearer $ANTHROPIC_API_KEY"
```

Despite its name, `$ANTHROPIC_API_KEY` must hold the OAuth token from step 1. The `anthropic-version` header is an optional string, and you may also pass the optional `anthropic-beta` header, which is an array of AnthropicBeta values.

**4. Read the result.** HTTP 200 comes with a `BetaServiceAccount` object:

```json
{
  "id": "svac_01SDCCSbTxrXDpWc1phhtcfK",
  "archived_at": "2019-12-27T18:11:19.117Z",
  "archived_by_actor_id": "archived_by_actor_id",
  "created_at": "2024-10-30T23:58:27.427722Z",
  "created_by_actor_id": "created_by_actor_id",
  "description": "description",
  "name": "ci-deploy-bot",
  "organization_role": "admin",
  "type": "service_account",
  "updated_at": "2024-10-30T23:58:27.427722Z",
  "updated_by_actor_id": "updated_by_actor_id"
}
```